# `match.condition` of a Bundle Domain

`condition` is a field in the `match` object of a returned Bundle Domain, the network rule that allows or blocks requests in the sessions that can use a Claude Tag Bundle. It holds a CEL expression that the covered requests also fit, or null when the rule has none. The beta Claude API for Bundle Domains cannot set it.

```json
{
  "condition": null,
  "hosts": ["example.com"],
  "methods": ["GET", "HEAD", "OPTIONS"],
  "path_patterns": ["^/docs(/|$)"],
  "ports": [443]
}
```

The example is a `match` object from a Create Bundle Domain response.